Two beekeeping-log assistants, both on Claude Sonnet 5.5, shorten season-long conversations. One lets the Claude API do it. The other drops its oldest turns in app code, and only that one loses reasoning.

Where the shortening happens explains the gap. The preserved-thinking check, which requires each replayed `thinking` block to match the system prompt, tools and messages before it, compares the conversation as the client sent it. Server-side threshold compaction and context editing leave that compared prefix unchanged. They are Tier 0: not an edit, nothing to fix, nothing to report.

Dropping the oldest turns is rolling truncation, a Tier 3 recurring break. Tail-kept compaction and background compaction, where a second request writes a summary that is swapped in later, share that tier. Each recurs on every conversation long enough to reach it, so the second developer should measure the drops and then decide.